**Q: Okay, my Ruby function finished and I have its output as a string. How does that get back to the Claude Managed Agents session that called my custom tool?**

A: Send a `user.custom_tool_result` event:

```ruby
client.beta.sessions.events.send_(
  session.id,
  events: [{
    type: "user.custom_tool_result",
    custom_tool_use_id: "sevt_abc123", # the agent.custom_tool_use event's id
    content: [{type: "text", text: "All 42 tests passed."}]
  }]
)
```

`custom_tool_use_id` is the `id` of the `agent.custom_tool_use` event that carried the call, a value starting with `sevt_`. Your string goes inside `content` as a text block in an array.

This step is for permitted calls only, so check that event's `evaluated_permission` before the function runs at all. An `ask` call must be confirmed before the tool executes, and a `deny` call is never run and never answered.